**The link to a template-based artifact**

When Claude Code creates an artifact from a claude.ai template such as Claude Design or Claude Docs, the link it gives you opens that template's editor on claude.ai. There you can edit the artifact yourself. Editing through Claude remains possible too: keep asking for changes from your Claude Code session. Artifacts are available on Pro, Max, Ultra, Team, and Enterprise plans, and Team and Enterprise organizations need the template turned on.